**Q: If Anthropic approves our customer, isn't that approval what creates zero data retention? Why would we need a contract of our own?**

A: Approval only answers who may use it. When end customers apply to Anthropic for zero data retention (ZDR) through a Claude Platform vendor, three pieces each do one job. ZDR itself comes from your Legacy ZDR arrangement. The Platform Zero Data Retention terms extend that ZDR to the Covered Models they cover. Anthropic's approval then determines which end customers can use ZDR on those models. The Legacy ZDR arrangement has to belong to the organization that serves your end customers. If that organization doesn't have one, contact your account team.